**Two vaults on one session, both with a credential for the same MCP server. Which gets used?**

The first vault with a match wins. A Claude Managed Agents (beta) session accepts several vaults, each a collection of stored credentials, through its `vault_ids` list, and when more than one holds a matching credential, the earliest match is the one applied. In this Python example, if both vaults cover the same `mcp_server_url`, the credential from `primary_vault` is used:

```python
session = client.beta.sessions.create(
    agent=agent.id,
    environment_id=environment.id,
    vault_ids=[primary_vault.id, fallback_vault.id],
)
```

List the vault you want to take precedence first. This kind of overlap arises between vaults: inside a single vault, `mcp_server_url` has to be unique among active credentials, and creating a duplicate returns a 409.